# A Conversation About Where to Start a Preserved-Thinking Audit

Two engineers are discussing a research assistant built on the Claude API with Claude Fable 5.1. That model has preserved thinking: a `thinking` block fails its check when the system prompt, tools or messages before it have been edited.

**Ines:** I want to know what we edit, but I can't risk live sessions.

**Tom:** Send only the beta header, `anthropic-beta: thinking-binding-controls-2026-08-01`, and leave `thinking.block_binding` out. The model gets the same input, and the header doesn't turn enforcement on. On requests that return no error, the API records the check and gives you a `thinking_mismatch_allowed` entry for each failing block. For production traffic, that is the zero-risk method.

**Ines:** So when is anything enforced at my request?

**Tom:** When you also set `prefix_mismatch_behavior` under `block_binding`. Each request opts in through that field, and it's how you learn the cost of enforcement.

**Ines:** Say I find several edits. What do I write down?

**Tom:** Four things per edit: the `pattern`, which is the cause as the API words it, the code site, the traffic class, and whether someone meant it.

**Ines:** We stamp the time into the system prompt, and nobody uses it. A plugin also shows up inline on the second request.

**Tom:** Both are accidental, so remove them entirely.

**Ines:** Our compaction is essential, and users have a reset button that opens a new conversation.

**Tom:** Those are deliberate. A deliberate edit gets replaced with its append-only form, one that leaves earlier content alone. Where that form doesn't exist yet, you measure first and decide afterward.